# Code review: a message thread client for the Claude API (Python SDK)

This change adopts message threads, the beta feature that stores a conversation on the server so that later calls send only new messages. `send` is the project's wrapper that makes a Messages request, and `fixed` holds the model and `max_tokens`.

```python
def next_turn(send, fixed, new_message, previous):
    request = fixed | {
        "messages": [new_message],
        "thread": {"type": "continue", "previous_message_id": previous.id},
    }
    return send(betas=["message-threads-2026-08-12"], **request)
```

**Comment 1: caching was dropped.** The request has no `cache_control`. Threads leave prompt caching to you, so add `"cache_control": {"type": "ephemeral"}` at the top level of this request and of the one that creates the thread.

**Comment 2: a lost thread is unhandled.** A continuation can fail with `thread_not_found`, `thread_already_continued`, or `thread_continue_in_flight`. The code appears in the error body under `error.details.error_code`, and each of the three means that this thread can't be continued. Catch `anthropic.NotFoundError` and `anthropic.BadRequestError`, check the code, and re-raise everything else so that unrelated failures stay visible.

**Comment 3: there is nothing to recover from.** The function never sees the system prompt or earlier turns. Recovery means resending all of it with `"thread": {"type": "create"}`, so the client must keep its own copy.

```python
import anthropic

BETAS = ["message-threads-2026-08-12"]
LOST = ("thread_not_found", "thread_already_continued", "thread_continue_in_flight")

def next_turn(send, fixed, system, history, previous):
    fixed = fixed | {"cache_control": {"type": "ephemeral"}}
    thread = {"type": "continue", "previous_message_id": previous.id}
    try:
        return send(betas=BETAS, messages=history[-1:], thread=thread, **fixed)
    except (anthropic.NotFoundError, anthropic.BadRequestError) as e:
        details = e.body.get("error", {}).get("details") if isinstance(e.body, dict) else None
        if (details or {}).get("error_code") not in LOST:
            raise
        return send(betas=BETAS, system=system, messages=history, thread={"type": "create"}, **fixed)
```

In the revision, the caller appends the new user message to `history` before calling and appends the assistant reply afterward.